**Phished connector: create tools for people and organizational structure**

The Phished connector for Claude, listed in the Claude Marketplace, includes five tools that create people and organizational structure in a Phished tenant, the user's own Phished environment that the connector links to Claude:

- `create-administrator`
- `create-recipient`
- `create-department`
- `create-location`
- `create-target-list`

Each tool name ends with the kind of object it adds: an administrator, a recipient, a department, a location or a target list.